**I assumed multi-tool responses only worked on Anthropic's own API. Will we lose them on Bedrock or Foundry?**

You won't. Parallel tool use, meaning several tool calls from Claude in one response, is available through the Messages API for all models on these platforms:

- Amazon Bedrock
- Amazon Bedrock (bedrock-runtime)
- Claude Models on Google Cloud (Google managed)
- Microsoft Foundry

On all four the Messages API status is Available, not beta. As a Messages API feature it is on by default, and setting `disable_parallel_tool_use: true` inside `tool_choice` turns it off. Your code should be ready for more than one `tool_use` block per assistant turn and should return all the matching `tool_result` blocks in a single user message.